**Decision guide: what to do next with an interactive canvas in Claude.ai**

Claude has built an interactive scatter plot in your Claude.ai conversation. You placed points, dragged them, and watched the regression line respond. The next step depends on what you need.

**You noticed a behavior and want the reason.** Ask for the math behind it, for example the leverage formula and where horizontal distance appears in it. Claude adds a second visual below the first that shows the formula in action.

**You want to compare two things on the same data.** Ask Claude to overlay the second one on your existing canvas: "Overlay a robust regression on the same points I made. I want to drag the outlier and watch both lines move." Both remain visible, and dragging reveals how differently they respond.

**You want to check your instinct.** Request a prediction test: "Give me a few test patterns — show me a scatter and ask me to predict what one outlier will do before I drag it." Claude generates the test scatters, you commit to a prediction before dragging, and Claude tells you whether you were right.

**You want to keep the visual.** Hover over it to see the options. Copy as image puts the visual into your notes. Save as Artifact is the choice if you want to drag points again later, since it keeps the canvas interactive.

**You want to find the next gap.** Ask Claude to write up what you now understand. The visual surfaced one gap, and putting the idea into words often surfaces another.